A QA team testing a point-of-sale desktop app asked Claude to ring up a sample order. Their parser looked for a call named "computer", found none, and logged the reply as empty. The request had declared `computer_toolset_20260801`, the computer use toolset on the Claude API, and that toolset names each call after the individual action, known as a member tool.

Whenever Claude acts on the desktop with it, the response has a `stop_reason` of `tool_use` and holds one or more `tool_use` blocks. The `name` field is a member such as `screenshot`, `left_click` or `type`, and the word "computer" appears in `toolset_name`:

```json
{
  "type": "tool_use",
  "id": "toolu_01WkoTUvSHDzTBu2xnGk8Ep8",
  "name": "left_click",
  "toolset_name": "computer",
  "input": { "coordinate": [512, 742] }
}
```

The parser should check `toolset_name` to recognize desktop calls, then read `name` to learn the action.